**Message Batches: `thread` fails per request item**

Message Batches is one of the Claude API features that message threads (beta) don't support. A request item in a batch that includes the `thread` parameter ends with an `invalid_request_error`, and that outcome is reported in the batch results. Items prepared for a batch should therefore be written without `thread`, the parameter that otherwise creates or continues a server-held conversation on the Messages API.